**Capturing complete Messages API traffic from Claude Code**

The request and response JSON that Claude Code exchanges with the Anthropic Messages API can be exported as `api_request_body` / `api_response_body` log events, though this is off by default. There are two modes: inline bodies cut at the content limit (60 KB by default), or whole bodies saved on disk and referenced by `body_ref`. The data may hold a whole conversation's history, and opting in counts as consent to whatever `OTEL_LOG_USER_PROMPTS`, `OTEL_LOG_TOOL_DETAILS` and `OTEL_LOG_TOOL_CONTENT` would expose. `OTEL_LOG_RAW_API_BODIES` selects the mode: `1` for inline, `file:<dir>` for disk.

```bash
export OTEL_LOG_RAW_API_BODIES="file:<dir>"
```